**We run Claude Code sessions through a self-hosted Agent Proxy. What's the proper way to make one particular host unreachable from those sessions?**

Two things have to hold at the same time. First, keep your runners under the runner egress rule. Second, block the host at the self-hosted Agent Proxy, which is the HTTPS proxy that runners and sessions connect to.

At the proxy, you can either write a request hook that blocks the host, or make sure that no Claude Tag bundle and no directly added connector or domain allows it, wildcards included. Be aware that sessions reach some hosts with no bundle at all, such as the Anthropic hosts allowed by default. Blocking GitHub's hosts has its own limits, so check those if GitHub is the target.